A product manager on Anthropic's Claude Code team can now turn customer feedback into a pull request by discussing ideas and tradeoffs with Claude Tag and having it open one. Anthropic described this widening of who can act on feedback as among the largest changes the team has seen. Review, fixes, and the approval decision are then carried by Claude Ship, which the team uses on many of its own pull requests.